A fund analyst is drafting the closing slides of an investment memo deck and wonders what they must contain and whether scenarios belong there.

The synthesis step of the competitive-analysis skill in Anthropic's anthropics/financial-services repository requires three elements: durable advantages that are hard to replicate, mapped to moat categories; structural vulnerabilities that are hard to fix; and current state versus trajectory. Investment contexts add a bull/base/bear table with a probability and key driver for each scenario, as in the skill's template:

```
| Scenario | Probability | Key driver |
|---|---|---|
| Bull | 30% | Market share gains, margin expansion |
| Base | 50% | Current trajectory continues |
| Bear | 20% | Competitive pressure, margin compression |
```

The table is skipped if Phase 1 scoping, the questions asked before research begins, said it wasn't needed. The repository states that its output is draft work for review by a qualified professional, not investment advice.